`Error: Workspace not trusted` is a Claude Code command-line error that is not tied to a single feature. It can appear when you start Remote Control, and it can also appear when you run `claude ultrareview`. The wording is identical in both cases, so the action you were attempting tells you which feature was stopped.